**Q: My team pays for Claude Code through the API, with no Team or Enterprise subscription. What do I have for keeping the bill under control?**

As an API organization, your controls are in the Claude Console, where usage is billed per token to your organization. Two mechanisms manage Claude Code spend there: the spend limit on the organization as a whole, and workspaces. A workspace can be given a spend limit of its own, which you set in the Console.

The Console is also where you watch the results, since it offers cost and usage reporting.